**A conversation about pairing a private index with Claude's web search tool**

"We want `claude-opus-5-6` to answer from our live ticket index and from the public web," the newer engineer said. "How should our own data reach it through the Messages API?"

"Define a custom tool and have it return `search_result` blocks," her colleague answered. "Those are content blocks with a `source`, a `title` and text, and Claude cites them the way it cites web results. Your index changes constantly and the query depends on the user, so tool-based search is the fit. It's meant for real-time searches and dynamic RAG."

"The index can return hundreds of tickets."

"Send back only the most relevant. A large pile of results can overflow the context."

She asked whether citations could stay off for the tickets, since only the web pages seemed to need links.

"Not in this design. When the web search tool is enabled in the same request, all of your `search_result` blocks must have citations enabled. They start out disabled, so you have to set the field yourself on each block." He wrote it out:

```json
{
  "type": "search_result",
  "source": "https://support.company.com/tickets/4821",
  "title": "Alert delay after upgrade",
  "content": [
    { "type": "text", "text": "Symptom: alerts arrive late after upgrading." },
    { "type": "text", "text": "Resolution: restart the collector service." }
  ],
  "citations": { "enabled": true }
}
```

"Why is the ticket in two pieces?"

"Citations cover whole text blocks. If you break a long ticket into logical parts, `claude-opus-5-6` gets finer boundaries and can attach a reference to the resolution alone. Leave it as one block and each citation returns the entire ticket."